**I assumed a Claude Tag Bundle's target ID was just the Slack channel ID. And will it change if I detach the Bundle and reattach it?**

The assumption is wrong, and the ID will not change. A Bundle target records one Bundle attached to one Slack channel or workspace, and its ID is opaque. It is never the ID of the channel or workspace itself, so you can't pass a Slack channel ID where a target ID is expected. The target ID is stable, though: a given pairing of Bundle and channel (or workspace) always gets the same one. Detach the Bundle, attach it again, and the ID you stored earlier is the one that comes back. This applies to the Claude Tag API beta for Claude Enterprise organizations.